**Migration note: moving a cited PDF from a URL to the Claude Files API**

An application answers questions about a product manual using the Claude API citations feature, which returns the passages behind Claude's statements. The manual was hosted at a public address that is being taken down, so the Python code has to supply the PDF another way.

**Before.** The `document` block pointed at the address and was followed by a `text` block holding the question:

```python
content = [
    {
        "type": "document",
        "source": {"type": "url", "url": manual_url},
        "citations": {"enabled": True},
    },
    {"type": "text", "text": "Summarize this document."},
]
```

**Options.** PDFs can be supplied as a URL, as base64-encoded data, or by `file_id`. That matches the general rule for citation documents (plain text, PDF and custom content are the three types): a document is either placed in the message as base64, text or URL, or uploaded through the Files API and referenced afterward. The team picked the upload.

**After.** The upload returns an `id`, which becomes `file_id`. Only `source` changes:

```python
content = [
    {
        "type": "document",
        "source": {"type": "file", "file_id": file_id},
        "citations": {"enabled": True},
    },
    {"type": "text", "text": "Summarize this document."},
]
```

An uploaded plain text file uses this same shape.

**What stays the same.** The document is still a PDF, so citations still have the type `page_location`, with `cited_text`, `document_index`, `document_title`, `start_page_number` and `end_page_number`. The first page is number 1 and the end number is exclusive, so the code that prints "page 1" for start 1 and end 2 needs no edit. `cited_text` remains outside the output token count.